An operations engineer named Elif wants her company's server to drop employees into the morning stand-up automatically. She has spent an hour looking through Zoom's API for a call that puts a given person into a given meeting.

The Zoom plugin for Claude, partner-built and published in Anthropic's knowledge-work-plugins repository, lists her assumption among the common mistakes in its meeting-links guide: expecting an API endpoint to "join a user to a meeting". The guide also counts the request "Join meeting via API" as part of a high-frequency confusion cluster.

It offers two routes instead. Elif can use the `join_url`, the meeting link, if she is sending employees to the Zoom client or Zoom web client and needs no embedded UI. She can use the Meeting SDK if the meeting must be embedded inside an app or she needs SDK-level control over the experience.